**Q: What are my options for cutting documents into pieces for retrieval? Short version, please.**

There are three main text chunking strategies for a RAG (Retrieval Augmented Generation) pipeline, as covered in the Claude Academy course "Claude with Amazon Bedrock":

- **Size-based:** The text is divided into strings of equal length.
- **Structure-based:** The text is split along the document's own structure, such as headers, paragraphs or sections.
- **Semantic-based:** Related sentences or sections are grouped using NLP (natural language processing) techniques.

Each comes with a condition. Size-based chunking typically adds overlap between chunks to preserve context, structure-based chunking needs a known document structure, and semantic-based chunking is costly but produces more relevant chunks.